A backend engineer named Tomás learns best when an idea is explained first and walked through afterward. He keeps seeing three Model Context Protocol (MCP) terms in his team's code reviews and wants lessons that treat each of them in that order.

The "Core MCP features" section of the Claude Academy course "Model Context Protocol: Advanced Topics" is organized that way. It covers three topics: sampling, log and progress notifications, and roots. Every topic lesson has its own walkthrough lesson directly after it, giving six lessons in this sequence:

1. Sampling
2. Sampling walkthrough
3. Log and progress notifications
4. Notifications walkthrough
5. Roots
6. Roots walkthrough

Tomás can take them in pairs. If roots is his most pressing question, the pair he needs is "Roots" followed by "Roots walkthrough".